When a Claude API request sets effort (the cost-versus-quality level) through a system message and sends a beta header with it, the feature in use is per-message effort. Before relying on it, confirm that the platform and the model both support it. Placement of the message is governed by rules, as are the moment the new level starts to apply and its duration. The feature brings specific restrictions and errors too.